Idle compaction in the VS Code extension and in Claude Desktop's Code tab tells the user when it has acted. After a conversation of 200K tokens or more has been idle for about an hour and has been summarized, a notice appears that says "a summary written while you were away." In the VS Code panel, for example, the notice reports that an idle chat was compacted using such a summary.